**Is time-window polling of the Compliance API Activity Feed just the beginner option? A colleague insists that real systems always use cursors.**

Window polling, where each request is bounded by `created_at.gte` and `created_at.lt`, is one of two supported production patterns for Anthropic's Activity Feed, and it returns the same `Activity` objects as cursor-driven reads. It is the right choice when three things are true: the pipeline runs on a fixed schedule, you prefer stateless workers, and you can tolerate replaying or overlapping windows.

An hourly batch job on workers that keep nothing between runs fits that description, as long as it deduplicates on the activity `id`. Cursors suit a different case: lowest latency, no re-reading of drained pages, and durable storage for the cursor.